Can a long-running agent shrink its history in the background, or keep its last turns word for word, and still hold on to earlier reasoning? On Claude API models with preserved thinking, such as Opus 5.5+, a thinking block fails once the messages before it are rewritten. If the product can't use on-demand compaction, these two schemes offer no natural way around that. The team measures the loss and picks a `prefix_mismatch_behavior` value, `"drop_block"` or `"error"`. The beta whose absence forces this choice is `compact-2026-09-04`.